**The five-minute lifetime of the prompt cache**

The prompt cache on the Messages API expires five minutes after the start of the most recent request that used it. The clock begins when that request starts, not when Claude finishes replying, so the time spent producing the reply uses up part of the window. If a reply takes four minutes, just one minute remains for the user to send the next message. For users who often need longer, adding `"ttl": "1h"` to `cache_control` gives a one-hour cache at a higher write cost.